`product_listings` and `ugc` are the two domains that the Claude Cookbook guide "Content policy enforcement with Claude" runs besides `ad_creatives`. The first covers third-party marketplace listings: counterfeit signals, medical claims, off-platform payment, and seller-tier and regional rules. The second covers community comments and reviews: harassment, PII, spam and surface-scoped profanity rules. All of the data is synthetic, and the rules only illustrate the pattern, so they should not be used as compliance guidance.